**Does the Zoom Plugin for Claude have anything on licensing, or is it only about writing code?**

It does cover licensing. The Zoom Plugin, a partner-built plugin in Anthropic's knowledge-work-plugins GitHub repository, includes a reference titled "Video SDK Licensing and Account Prereqs" inside its video-sdk skill. That reference is organized around two questions it describes as common on forums. One is "How do I assign a Video SDK license to a user?" The other is "Why does Video SDK feature X not work on this account?", where X stands for whichever Zoom Video SDK feature is failing. The file is located at `partner-built/zoom-plugin/skills/video-sdk/references/licensing-and-entitlements.md`.